An engineer inherits a newsletter-summarizing service with a growing bill and no clear picture of which calls are expensive. Anthropic's `cost-optimize` command, part of the claude-api skill, runs a holistic cost audit of application code that uses the Claude API. She starts it in Claude Code:

```
/claude-api cost-optimize
```

According to the article "Reducing cost and improving performance with Claude Platform," it begins by profiling where tokens go, using whichever data is available. With a Claude Admin API key, it draws on the organization's usage and cost reports. If the application logs the usage object on each API response, it uses that. Failing both, it reads the request-building code and estimates. She has neither a key nor logs, so her profile will be an estimate made from the code.